**Sizing Slurm time and memory for batches of binder candidates**

Timing a single small batch gives a measurement from which to choose `--time` and `--mem` for larger Slurm jobs, and splitting a batch reduces what any one job must handle. Both steps address requests that were too low for the amount of work submitted. In Binder Gauntlet, Anthropic's binder design guide in the anthropics/life-sciences repository, the cluster troubleshooting table recommends them when `sacct`, the Slurm command used for status and failure reasons, reports a job state of `TIMEOUT` or `OUT_OF_MEMORY`.